**Where a transcript ends up after a run**

After a brand-new session finishes, its transcript is still on the container's local disk. After a run that was resumed from external storage finishes, the local file has been deleted, and the external copy is the sole durable one. In both cases the write order during the run is the same: the `claude` subprocess writes locally, then the SDK sends each batch onward. This dual-write behavior is how the Claude Agent SDK's `SessionStore` works, and it is why the store counts as a mirror instead of a substitute for disk.